Summarizing only part of a conversation is a matter of what goes into the request. With the Claude Python SDK and Claude Fable 5.1, pass just the first user message and reply, withhold the newer turn, and send the conversation's own system prompt, thinking config and beta headers (`compact-2026-09-04` among them). Before using the result, verify that `stop_reason` equals `"compaction"`, since otherwise there is no summary. The argument that triggers this beta on-demand summary is `compaction`:

```python
summary = client.beta.messages.create(
    model=MODEL, max_tokens=16000, system=SYSTEM,
    betas=BETAS, thinking=THINKING,
    messages=history[:2],
    compaction={"type": "summarize"},
)
```